Forty garden centers share one plant-care assistant, and the developer's idea is a separate alert address at Anthropic for each store. The rollout loop registers 32 of them, then stops with a `400`.

That is the cap on organization webhook endpoints, the URLs where Anthropic sends events about an organization (beta on the Claude API, managed through the Admin API). An organization can have 32, and any request that would take it past that number fails with a `400`.

One endpoint can list several event types in `enabled_events`, so a single receiver can take the events and the chain's own code can pass them along to stores. Surplus endpoints are removed with `DELETE /v1/organizations/webhooks/{webhook_endpoint_id}`. When counting what exists, note that `GET /v1/organizations/webhooks` returns up to 20 by default. Setting `limit` raises that to as many as 100.